**Checking the SDK's httpx-aiohttp copy against its origin**

To verify where the Anthropic SDK for Python's vendored aiohttp transport code came from, a reader can use recorded sha256 hashes: one for the `httpx_aiohttp-0.2.0.tar.gz` source distribution and one for each of its files `__init__.py` (305 bytes), `client.py` (1,805 bytes) and `transport.py` (7,109 bytes). Setting aside the provenance header that Anthropic PBC put on every file in 2026, the first two match upstream byte for byte, while `transport.py` carries only the listed modifications. These hashes are kept in the NOTICE.md of `src/anthropic/_vendor/httpx_aiohttp/`.